An animator is planning a six-episode web series about a lighthouse keeper. His worry is continuity: the keeper should look like the same person in episode six as in episode one.

OpenArt, an AI video agent platform powered by Claude, has a feature called Director mode for producing a project end to end, from idea to final cut. Its Claude Marketplace listing says that Director mode creates ads, brand films, series, social content and product launch videos "with consistent characters, products and brand details." A series is on that list, and consistent characters are what the animator is after. The same claim covers products and brand details, which would matter to a company making a product launch video or a run of ads.